**I've got a speedup idea for our Claude API agent that I really like, but a teammate says it may barely matter. How can that be?**

An idea helps only if it reaches the part of the wait where the time goes. An agent task's time includes every model call plus everything between calls: tool execution, the network, queues, rate-limit retries and your own processing. Suppose your idea is faster output, but the logs show that most of the task is spent running tools. The idea touches a small share of the wait, and changes that cut time outside the model matter more. Check the code and timing logs before testing. `/claude-api latency-optimize` keeps to your idea as the scope, and mentions another lever once when the time lies beyond its reach.